Three programs make up a ski-resort information system: a Python snow-report writer, a TypeScript lift-status site, and a C# kiosk app. Each already has its own networking object, and the team wants Claude requests to go out through it.

The Anthropic SDK lets a developer replace its HTTP client, the component that actually sends requests. The replacement is set when the SDK client is created, under a name that depends on the language:

- Python: `http_client`
- TypeScript: `fetch`
- C#: `HttpClient`

In the snow-report writer, with `resort_http` holding the team's own HTTP client:

```python
client = Anthropic(http_client=resort_http)
```

The lift-status site sets `fetch` and the kiosk sets `HttpClient` at the same point, client creation. Any SDK middleware registered on these clients continues to run, since a request reaches the custom HTTP client only after all middleware has run its "before" code.